**Is it true that the Code with Claude talk about Japan, India and Australia was about Claude being tuned differently for each country?**

That reading has the premise backwards. The Code with Claude session "Same model, three different worlds: Japan, India, Australia" starts from the idea that the model stays constant across locations. Anthropic's description of the session puts it this way: "Claude is identical in Tokyo, Mumbai, and Melbourne, but what gets built with it looks completely different." The variation that the session was set up to explore lies in what people make with Claude in each place. Three builders who anchor their local Claude communities were billed to compare what they see in their own scenes.